An IT lead at a logistics company manages Claude Code for sixty engineers, and she is tired of copying policy files onto laptops each time a tool integration is approved or banned. She wants to edit the approved and blocked lists in one web page.

Server-managed settings in Claude Code solve this. They let an administrator deliver `allowedMcpServers` (the allowlist of permitted MCP servers, which connect Claude Code to outside tools) and `deniedMcpServers` (the denylist of blocked ones) from the claude.ai admin console. To stop users from broadening the allowlist in their own settings, she also sets `allowManagedMcpServersOnly`:

```json
{
  "allowManagedMcpServersOnly": true,
  "allowedMcpServers": [
    { "serverUrl": "https://*.internal.example.com/*" }
  ]
}
```

Two limits apply. The `managed-mcp.json` file, which deploys a fixed server set, cannot be set through server-managed settings. A Claude Desktop session that starts before the app fetches server-managed lists can also receive servers that those lists block.